**Q: People on my team say "alias" and "pinned snapshot" about Claude models as if I should know the difference. What can I read to catch up?**

Read the Model IDs and versioning page in the Claude Platform documentation, which explains how model IDs, aliases and pinned snapshots work:

https://platform.claude.com/docs/en/about-claude/models/model-ids-and-versions

Claude Haiku 4.5 shows all three terms in action. On the Claude API its model ID is `claude-haiku-4-5-20251001`, which is a pinned snapshot. The shorter `claude-haiku-4-5` is an alias, a convenience name that resolves to that snapshot. IDs also vary by platform: the same model is `claude-haiku-4-5@20251001` on Claude Models on Google Cloud (Google managed) and `anthropic.claude-haiku-4-5` on Amazon Bedrock.